# How to audit a codebase for Claude models affected in late November 2026

Search your repositories and configuration for three model families:

```bash
grep -rnE "claude-sonnet-4-5|claude-opus-4-5|claude-opus-4-8" .
```

The short patterns also match the dated IDs. Sort the hits as follows.

1. **`claude-sonnet-4-5` or `claude-sonnet-4-5-20250929`.** Fix these first. Claude Sonnet 4.5 was retired on the Claude API on November 30, 2026, and every request to it has returned an error since. Anthropic recommended Claude Sonnet 5.5.
2. **`claude-opus-4-5` or `claude-opus-4-5-20251101`.** Schedule these. The deprecation of Claude Opus 4.5 was announced on November 23, 2026, with retirement on the Claude API set for January 22, 2027. The recommended target was Claude Opus 5.5.
3. **`claude-opus-4-8`.** Look for `speed: "fast"`, the fast mode setting, in the same request. From November 30, 2026, that pairing returned an error, although Claude Opus 4.8 remained available. Remove `speed` to keep the model, or move to Claude Opus 5.5 to keep fast mode.

Note which platform each hit calls. The retirement dates above are for the Claude API, and the Model deprecations page lists the dates that apply elsewhere.

Finish with Claude Managed Agents, reviewing each agent's settings directly in case they aren't in your repository. An agent that sets `speed: "fast"` on Claude Opus 4.8 needs an update. To stay on that model, send a `model` object without `speed` and repeat in it each setting that you want to keep. The update creates a new agent version, and you put that version to use with the same changes that apply when a model is retired.